**Decision guide: when something is missing or uncertain in an S&P Global earnings preview**

The `earnings-preview-single` skill, from the partner-built S&P Global plugin in Anthropic's `anthropics/financial-services` repository, writes an earnings preview for one company. It tells Claude what to do in four situations where the data falls short.

**Kensho Grounding returns nothing.** Rephrase the query, or write "data not available" in the report. Web search is never a fallback. The skill bans `WebSearch`, `WebFetch`, `web_search`, `brave_search`, `google_search` and every browser, URL fetch or scraping tool, and the ban holds even when Kensho is slow, empty or temporarily unavailable.

**The earnings call name does not make the quarter clear.** Normally the fiscal quarter and year are taken verbatim from the call name that `get_next_earnings_from_identifiers` or `get_earnings_from_identifiers` returns, and carried into the title, headers, tables and references. If the name is ambiguous, check it against the period labels from `get_financial_line_item_from_identifiers`.

**A management quote cannot be located word for word.** Drop the `<blockquote>` formatting and paraphrase in narrative voice, as in the skill's example "Management noted that data center demand remains significant". A blockquote is reserved for text copied exactly from the transcript, filler words and sentence fragments included. Rearranging, cleaning up or joining sentences from different parts of the call is not allowed.

**An intermediate result looks doubtful.** Recompute it from raw data instead of reusing the earlier figure. The Calculation Integrity Rule covers multi-step work such as implied quarterly figures from annual guidance, LTM (Last Twelve Months) P/E, year-over-year (y/y) growth rates and segment y/y changes. Each step is written out, and each intermediate result is verified before the next step uses it.